**Troubleshooting: "I can't find the delete method" in beta organization resources (Anthropic Python SDK)**

**Symptom.** A cleanup script assumes that each resource under `client.beta.organization` can be deleted, but some resources show no such method.

**Cause.** These beta resources do not all offer the same operations.

**Resources with no delete method in the SDK reference**

- Project tag keys, at `apps.project_tag_keys`, have only `retrieve(project_tag_key_id)`, returning `BetaProjectTagKey`, and `list(**params)`, returning `SyncPageCursor[BetaProjectTagKey]`. Both are GET requests, on /v1/organizations/apps/project_tag_keys with or without the key ID.
- Claude Tag Slack workspaces, at `claude_tag.slack_workspaces`, offer `retrieve(id, **params)`, `update(id, **params)` and `list(**params)`. The first two return `BetaClaudeTagSlackWorkspace`. A create method is absent as well.
- Claude Tag bundles, at `claude_tag.bundles`, offer `create(**params)`, `retrieve(bundle_id)` and `update(bundle_id, **params)`, each returning `BetaClaudeTagBundle`, along with `list(**params)`.

**Resources that can be deleted**

- A Claude Tag Slack channel is removed by `claude_tag.slack_channels.delete(id)`, which sends DELETE /v1/organizations/claude_tag/slack_channels/{id} and returns `BetaClaudeTagDeletedSlackChannel`. To see the channels first, call `slack_channels.list(**params)` for a `SyncPageCursor[BetaClaudeTagSlackChannel]`.
- The Claude Code managed settings of one RBAC (role-based access control) group are removed by `claude_code.managed_settings.rbac_groups.delete(rbac_group_id)`. It sends DELETE /v1/organizations/claude_code/managed_settings/rbac_groups/{rbac_group_id} and returns `BetaDeletedClaudeCodeRBACGroupManagedSettings`.

**Fix.** Among these five resources, limit the deletions to the two that support them:

```python
org = client.beta.organization

org.claude_tag.slack_channels.delete(channel_id)
org.claude_code.managed_settings.rbac_groups.delete(rbac_group_id)
```